A backend developer had been stuck for a day with an email error whenever she signed in from her terminal. Her administrator reported that the Ping Identity mappings for provisioning and single sign-on now sent the same address, and she asked what to do next.

She should sign in to the Claude Code CLI again through SSO:

```
claude auth login --sso
```

For a Console organization, the command is:

```
claude auth login --console --sso
```

Then she confirms that the email matches her provisioned seat. Claude pairs SSO logins with seats by an exact email match, so this check shows whether the fix reached her account. The SSO/SCIM email mismatch affects Enterprise plans and Console organizations that use SCIM provisioning.